For someone who wants a brief written answer to a question, with every figure accompanied by its source, the Claude marketplace on claude.com lists a plugin built for that purpose. The listing's own wording is "Ask a question and get a short report with the source beside each figure." The plugin that makes this offer is called Research Report Writer.